A sector head hands Mei-Lin a company that her research team has never written about. She needs to understand the business first and then put a value on it, and she wonders whether Claude can support both stages.

Two of the Claude for Financial Services Skills fit in sequence. These Skills are in research preview, and Claude for Financial Services users sign up on a waitlist for access. Mei-Lin starts with the initiating coverage research Skill, which covers business model analysis, competitive positioning and financial performance review. She then moves to the Discounted Cash Flow (DCF) modeling Skill for valuation. It builds models with WACC calculations, scenario toggles and sensitivity tables. Her second prompt reads:

```
Create a DCF model for Company XYZ, please use DCF skill
```

The request alone would trigger the DCF Skill automatically. The appended phrase guarantees that Claude uses it.